**An Entra token was exposed: what to switch off**

Imagine an Entra access token from an Azure Kubernetes Service pod ends up printed in a log that others can read. Such a token can be traded for an Anthropic access token that calls the Claude API, so the response on Anthropic's side is to disable the federation rule that accepts it. To narrow ahead of time the set of identities allowed to make that trade, write the rule with a tight `oid` claim match.